Work that a client will see should stay under human oversight, even when Claude drafted or edited it in Microsoft Word. Permissions and access controls should also be set appropriately. Anthropic gives both guidelines as best practices for Claude for Word, its add-in that is generally available to Pro, Max, Team, and Enterprise plans. A final deliverable or a document bound for a counterparty therefore gets a person's review before it is sent.